**`rate_limits` at organization and workspace level (Claude Admin API)**

`rate_limits` appears twice under `client.beta.organization` in the Python SDK. Directly beneath it, `rate_limits.list()` reports the organization's rate limits. Nested as `workspaces.rate_limits.list()`, it takes a `wrkspc_...` ID and reports on that one workspace. `model=...` and `group_type=...` are optional filters.

```python
client.beta.organization.rate_limits.list(model="claude-opus-5-6")
client.beta.organization.workspaces.rate_limits.list("wrkspc_...")
```

Both lists are paginated, so code should page through them instead of assuming a single response. They require an SDK release from August 26, 2026 or later.